**Right now I fetch every Agent Skill from the Claude API and keep the ones whose ID starts with `skill_`, to find our own uploads. Feels hacky. Is there a proper way?**

Yes, the List Skills call does this filtering for you. Its `source` parameter narrows the results by skill type, so passing `source="custom"` in the Python SDK returns only the Skills uploaded to your workspace and leaves out Anthropic's pre-built ones. If you still want the full list and need to tell entries apart, read `skill.source.type` on each item instead of parsing IDs. The List Skills API supports pagination as well.

```python
client = anthropic.Anthropic()

custom_skills = client.skills.list(source="custom")

for skill in client.skills.list():
    print(f"{skill.id} -> {skill.source.type}")
```